**People sit watching a spinner while our Claude assistant works. I figured lowering `max_tokens` would protect them. Right unit?**

Probably not. Choose the unit that matches the problem, and when a user is waiting the problem is seconds. The limit for seconds is a pair: a task timeout enforced by your code, which Claude can't see, and the elapsed time shown to the model, which it can pace itself to. Token limits (`max_tokens` and a task budget) fit a different complaint, replies that run long. Call limits (a cap on calls per task and a last-call message) fit agents where looping is the risk. Set the timeout above what healthy tasks need, and check your eval, because pressure to finish can cost quality.